Confirmation that a Claude Tag Bundle credential is gone arrives as an HTTP 200 response with a short JSON body:

```json
{
  "bundle_credential_id": "bundle_credential_id",
  "type": "bundle_credential_deleted"
}
```

The former identifier of the credential is in `bundle_credential_id`, and `type` reads `"bundle_credential_deleted"`. In the Claude API, this return value of the beta Delete Bundle Credential endpoint is called `BetaClaudeTagDeletedBundleCredential`.